The results file she expected is missing. A developer of a knitting-pattern assistant on Claude Sonnet 5.5 pointed the preserved-thinking probe at her saved requests, hoping to see which earlier reasoning blocks the Claude API discards after her app edits a conversation's history. The script printed a plan and exited.

That is the intended behavior of `drop_block_probe.py`, a Python script that contacts the API only when given `--yes`. Invoked bare, it shows what it would send and stops, so no request leaves her machine. Once she has read the plan, she adds the flag:

```text
python3 shared/preserved-thinking-migration/drop_block_probe.py captures/ --yes --json probe.json
```

From that point each replayed request to `/v1/messages` is billed, so the spending needs approval first. The free pass with `--count-tokens --mode error` requires `--yes` as well.